**Surely `mcp-proxy` verifies that requests come from the tunnel client? I assumed the host itself didn't need much lockdown for a Claude Enterprise MCP tunnel.**

That assumption is wrong. The stack's proxy, `mcp-proxy`, doesn't authenticate its caller, which means any process that can reach it can reach the MCP servers behind it. Protection comes from keeping other processes away from the proxy. On a Docker Compose install, that takes three measures:

- Leave `ports` entries out of the Compose file altogether.
- Don't let other containers onto the Docker network that Compose creates.
- Limit who can run processes on the host.

The last measure makes host access part of the security of your MCP servers, so the host does need lockdown.